Farah has just joined a publishing company as its security reviewer. She wants a list of everyone able to rewrite the rules about who approves pull requests, and she starts by hunting for a separate list of rule editors.

For Claude Approvals, the answer sits in GitHub. Approvals adds a check to pull requests that follows a policy, and that policy is a file in the repository, such as `.claude/approvals.yml`. GitHub permissions therefore decide who can change it: anyone who can merge into the default branch can change a policy file.

Farah reviews who can merge into the default branch and treats those accounts as possible policy editors. She also confirms that GitHub requires pull requests on that branch, because a push directly to the default branch gets no **Claude Approvals** check.